**Worked example: matching a request log to Anthropic Rust SDK calls**

A dashboard written with the Anthropic Rust SDK logged eight requests to beta organization endpoints. The task is to name the method and return type behind each one.

```
GET /v1/organizations/rate_limits
GET /v1/organizations/analytics/summaries
GET /v1/organizations/analytics/users
GET /v1/organizations/analytics/usage
GET /v1/organizations/analytics/connectors
GET /v1/organizations/analytics/plugins
GET /v1/organizations/analytics/skills
GET /v1/organizations/analytics/artifacts
```

**Line 1.** The path has no workspace segment, so this is `client.beta().organization().rate_limits().list(RateLimitListParams)`, and awaiting it returns `Page<BetaOrganizationRateLimit>`. That resource has no method besides `list`. If the dashboard later needs to change a limit, `update` exists only under `client.beta().organization().workspaces().rate_limits()`.

**Lines 2 to 8.** Each path contains `analytics`, so each call begins with `client.beta().organization().analytics()`. The last path segment names the resource, and the method is `list`.

| Line | Call after `analytics()` | Awaited result |
| --- | --- | --- |
| 2 | `summaries().list(SummaryListParams)` | `Page<BetaAnalyticsSingleDayActivitySummary>` |
| 3 | `users().list(UserListParams)` | `Page<BetaAnalyticsUserActivity>` |
| 4 | `usage().list(UsageListParams)` | `Page<BetaAnalyticsUsageItem>` |
| 5 | `connectors().list(ConnectorListParams)` | `Page<BetaAnalyticsConnectorActivity>` |
| 6 | `plugins().list(PluginListParams)` | `Page<BetaAnalyticsPluginActivity>` |
| 7 | `skills().list(SkillListParams)` | `Page<BetaAnalyticsSkillActivity>` |
| 8 | `artifacts().list(ArtifactListParams)` | `Page<BetaAnalyticsArtifactActivity>` |

Five of these seven item types end in `Activity`: those for users, connectors, plugins, skills and artifacts. The two exceptions are summaries, whose items are `BetaAnalyticsSingleDayActivitySummary`, and usage, whose items are `BetaAnalyticsUsageItem`.